A law student on a moot court team has found an opinion that seems to favor his side. His coach wants more than the outcome. She asks why the court decided as it did and which sentences in the opinion say so, and she wants to be able to open the original herself.

The Midpage Legal Research plugin lets Claude do this kind of work. Claude can analyze case law, examine the reasoning, and retrieve supporting quotations. Those quotations come with links to where the text appears.

In practice, the student can ask Claude to examine the opinion's reasoning and pull the passages that support his point. He can then pass the quotations and their links to the coach, who can read each passage in the original. He needs a Midpage account for the plugin to work.